**Today's numbers are missing, and last week's have moved**

A reporting analyst at a hospital network schedules a morning job to fetch the same day's activity in Claude chat projects. It returns an error, and some figures she saved earlier no longer match a fresh pull.

Both symptoms follow from how the `date` parameter works on the Claude API's Get Chat Project Usage endpoint (`GET /v1/organizations/analytics/apps/chat/projects`, for Claude Enterprise organizations, with a `read:analytics` API key). The parameter selects one day, written as a UTC date in YYYY-MM-DD format, such as `date=2026-04-14`, and it cannot be earlier than 2026-01-01. Data is typically available with a 1-day lag, although the lag varies by query. The error for a too-recent date names the latest available day, so she can retry with that one. Published figures may also be revised by a few percent over the following days, which explains the shifted totals.